**Worked Example: Matching a Sale to the PayPal MCP Server's Tools**

This example follows one sale by a small shop and pairs each stage with tools from the PayPal connector's listing in the Claude marketplace. The connector is the PayPal MCP server, which enables AI agents to interact with the PayPal platform. The pairings below are drawn from the tool names in the listing.

**Stage 1: the product.** The shop starts with an item to sell. Three listed tools concern products: `create_product`, `list_product` and `show_product_details`.

**Stage 2: the order.** A customer decides to buy the item. For orders, the listing names `create_order`, `pay_order` and `get_order`.

**Stage 3: the shipment.** Once the parcel leaves the shop, the relevant pair is `create_shipment_tracking` and `get_shipment_tracking`, the two shipment tracking tools in the listing.

**Stage 4a: a refund.** Suppose the customer returns the item and the shop agrees to give the money back. The refund tools listed are `create_refund` and `get_refund`.

**Stage 4b: a dispute.** Suppose instead that the customer raises a dispute. The listing has three dispute tools: `list_disputes`, `get_dispute` and `accept_dispute_claim`.

**Stage 5: the review.** When the owner later looks over the shop's activity, the listed tool for transactions is `list_transaction`.

Together the stages touch 14 tools: three for products, three for orders, two for shipment tracking, two for refunds, three for disputes and one for transactions. Spelling matters when referring to them, because `list_product` and `list_transaction` are singular while `list_disputes` is plural.